Reports from the caption-checking helpers of a video-subtitling service come back in five different shapes, and two helpers looked in the wrong folder. The lead agent knew the folder and the 42-character line limit because the user had stated both at the start.

In Claude Managed Agents (beta), subagents in a multiagent session see none of the coordinator's conversation. Threads share the container's filesystem, but each has its own history. A delegated task must therefore carry three things: the paths, the constraints and the report format. A complete brief reads like this:

```
Check /mnt/session/outputs/ep03.srt. No line may exceed 42 characters.
Do not edit the file. Report each violation as cue number, length,
and a suggested rewrite; say plainly if there are none.
```

To make this routine, state in the coordinator's `system` prompt that every task it hands off includes input and output paths, constraints and the expected format.